Tomás, a new associate, has been told that the firm's regulatory tool keeps each client's work apart, but nobody showed him what to type.

In the regulatory-legal plugin from Anthropic's claude-for-legal repository, the command is `/regulatory-legal:matter-workspace`, and its argument pattern is:

```
<new | list | switch | close | none> [slug]
```

The first word picks the action. The skill dispatches on the first token of `$ARGUMENTS`, the text that follows the command, so the subcommand has to come before anything else. The slug, a short name for a matter, follows it and is optional in the pattern because `list` and `none` take no slug.

To see the firm's matters and then move to one of them, Tomás can type:

```
/regulatory-legal:matter-workspace list
/regulatory-legal:matter-workspace switch zenith-renewal
```